**Q: Checking my understanding: with the iManage Work Connector for MCP, Claude's access is limited by permissions and can be audited. Correct?**

Yes, that matches the claim in the iManage Work listing in the Claude marketplace. The listing says the connector ensures "permission-bound, auditable Claude access as your AI strategy evolves." Two properties are claimed there: Claude's access to iManage content is bound by permissions, and that access can be audited. The listing presents both as continuing to hold while an organization's approach to AI changes. MCP, named in the connector's title, is the open protocol through which it connects governed iManage content to Claude.